A translation agency sits on both sides of the same arrangement. Its client portal charges Claude usage to clients' accounts, while a transcription product from another company charges usage to the agency. The finance lead asks whose balance needs topping up in each case.

Both setups use Linked billing, the beta Claude Platform OAuth feature through which an app bills Claude API requests to a linked organization. What matters is the account of whichever organization gets billed. For portal requests billed to a client, that's the client's organization. For the transcription vendor's requests, it's the agency's own organization. Credit purchased in the Claude Console for the billed organization is able to cover these requests. Where the billed organization is on invoiced billing, the requests are invoiced to it. So the agency funds its own account for transcription, and each client funds theirs for the portal.